Understanding a crypto wallet can mean asking what it holds, how much it has gained or lost, and which other addresses are tied to it. A Claude user can get a full portfolio covering DeFi and perp positions, realized and unrealized profit and loss (PnL), top counterparties, and related addresses such as deployers and first funders. These wallet views come from the Nansen plugin, which groups them under "Understand wallets" in the Claude marketplace.